"Who is spending, and in which Claude product?" asks the controller of a dental-supply wholesaler on Claude Enterprise. The developer's legacy reports give one total per person and another per product, and he has been estimating the overlap in a spreadsheet.

The Usage and Cost Analytics API (beta) can group by `actor` (the identity behind a request) or `actor_type` together with other dimensions, on both usage and cost. That ability is one reason to leave the legacy Claude Enterprise reports. In the Python SDK, which sends the beta header itself:

```python
client = anthropic.Anthropic()

rows = client.beta.organization.analytics.cost.list(
    starting_at="2026-09-01T00:00:00Z",
    ending_at="2026-10-01T00:00:00Z",
    actor_types=["user_actor"],
    group_by=["actor", "product"],
    limit=100,
)
```

Each row is September's cost for one user in one product. The `actor_types` filter keeps only users, and the SDK fetches further pages as the rows are read.